**Environments in Claude Managed Agents are reusable**

An environment in Claude Managed Agents is the config for the sandbox where an agent's tools execute. It is separate from the agent config, which holds the tools, skills, model and system prompt. Environments are shared across agents, so one environment is not tied to a single agent. Before creating an environment for a new agent, check whether one already exists that can be reused.